A user may open a protocol request with far more than short answers: an investigator's brochure or technical specifications, preclinical or Phase 1/2 findings, market research or competitive analysis, chemistry data or a technical architecture description, manufacturing or engineering design documents, or a clinical rationale with preliminary efficacy/safety evidence. So that later protocol development steps can use such material, Claude is instructed to keep it in the JSON waypoint (metadata) file when it is substantial. The Clinical Trial Initialization Skill in Anthropic's anthropics/healthcare repository calls this captured material "initial_context".